**Where do the "80 percent faster, 90 percent cheaper" numbers people quote about the Claude API come from?**

They come from prompt caching, a feature for caching and reusing prompts. Anthropic released it as a beta feature in the Claude API on August 14, 2024, and described it as reducing latency by up to 80 percent and costs by up to 90 percent. Keep the words "up to" when you repeat the figures, since both are upper bounds and neither is promised for every request. The 80 percent figure refers to latency and the 90 percent figure to cost. Prompt caching was in beta at that launch and became available without a beta header on December 17, 2024.